**Filling in a dependency tracker. What goes under "status," "launched," and "end of life" for `claude-fable-5-2`?**

For status, enter Active (latest). For launch, enter November 9, 2026, the day Anthropic released Claude Fable 5.2.

The end-of-life field needs careful wording. Retirement is given as not sooner than November 9, 2027, which is one year after release. That date is the earliest point at which Claude Fable 5.2 could be retired, and it doesn't mean a shutdown is scheduled for that day. An entry such as "earliest retirement: November 9, 2027" records it accurately, whereas a bare date would read as a fixed deadline.